**My understanding is that Clinical Trial Forecast's copy editor pulls numbers out into a table once a paragraph holds more than three of them. Correct?**

That is right, with one qualifier: the numbers must be comparable. The copy-editing prompt of Anthropic's Clinical Trial Forecast skill tells Claude that where a paragraph carries more than three comparable numbers, it should move them into a table, either a new one or the existing one, and keep the prose for the argument.

A companion rule applies to all tables. Each gets a short paragraph underneath that says what the rows contribute and why they carry their weight. If the input already has such a paragraph, Claude keeps it and makes it readable.